**Does an integration for Claude need every component?**

A developer who only wants to teach Claude a workflow can ship skills and nothing else. Another who only needs Claude to reach a product's data can ship just an MCP connector. Both results are finished work, because the package format accepts a connector, skills, an MCP App for interactive UI, and commands and agents in whatever mix the integration calls for. This mix-and-match package is the Claude plugin.